**What happens to the guidance once a Messages API call ends?**

Anthropic runs the advisor model server-side, so it is fair to ask whether its guidance to the executor model lingers there. The guidance travels back to the application inside the API response, and nothing is kept in server-side storage afterward. Those two points make up the zero data retention (ZDR) details for the advisor tool, a beta feature on Claude Platform. Covered Models, Claude Opus 5.6 among them, remain subject to ZDR restrictions, including when one of them acts as the advisor.